**Quick decision rule, please: reuse an existing Console OAuth app or make a new one for Claude sign-up from our connector?**

Check two cases in order and take the first that fits:

1. Your product already lets people sign in with Claude. Open that OAuth app in the Claude Console and use it for the connector too. This holds even if you also have a separate app for Linked billing.
2. Your product doesn't support signing in with Claude yet. Create a new app, and make it a confidential client.

Sharing the app matters because each app assigns a person a different `sub`, which can produce duplicate accounts. Signing in with Claude is in beta, so endpoints, parameters and behavior can change.